# Section Lengths Compared: Task 1 of the Initiating-Coverage Skill

In Anthropic's financial-services GitHub repository, the equity-research skill called initiating-coverage gives each part of its Task 1 Company Research report a word target. The table lists the nine sections in the order in which they appear.

| No. | Section | Word target |
|---|---|---|
| 1 | Company Overview | 800-1,200 |
| 2 | Company History | 800-1,200 |
| 3 | Management Team | 1,000-1,400 |
| 4 | Products & Services | 700-1,000 |
| 5 | Customers & Go-to-Market | 500-700 |
| 6 | Industry Overview | 800-1,200 |
| 7 | Competitive Landscape | 700-1,000 |
| 8 | Market Opportunity (TAM, total addressable market) | 500-700 |
| 9 | Risk Assessment | 600-900 |

Management Team has the highest target. Three sections share the next tier of 800-1,200 words: Company Overview, Company History and Industry Overview. Products & Services is paired with Competitive Landscape at 700-1,000 words, and Risk Assessment alone is set at 600-900. The two shortest sections, at 500-700 words each, are Customers & Go-to-Market and Market Opportunity.

These targets feed directly into how the skill judges a completed Task 1. The whole document should meet a 6,000-8,000 word target, and the word count is to be verified. All 9 required sections must be present at their target lengths.

Length accounts for only two of the success criteria. The skill also asks for substantive analysis, not just description, for specific examples and quantitative data, and for proper citation of all sources.